Priya has listed her team's ignored local config files so that Claude Code copies them into new git worktrees, which are fresh checkouts of the repository. She now wants to know at which moments that list is consulted, because her team starts isolated work in more than one way.

The list is the `.worktreeinclude` file, and Claude Code reads it when Claude creates a git worktree through any of three routes:

- the `--worktree` flag
- the `EnterWorktree` tool
- a subagent configured with `isolation: worktree`

A subagent is a helper with its own system prompt and context window. Whether a teammate uses `--worktree`, Claude uses `EnterWorktree`, or an isolated subagent gets a worktree, the same file applies. In each case, only files that match a pattern in it and are also gitignored get copied.